Right after a dependency bump, a bakery chain's allergen-label writer starts having a few of its Claude requests rejected, while others pass. The team had upgraded to the newest major version of the Anthropic SDK as part of adopting Claude Models on Google Cloud (Anthropic managed), the Anthropic-operated API billed through Google Cloud Marketplace. Their first suspicion falls on Google credentials.

The API version deserves a look too. The newest major SDK versions send API version `2026-10-21`, and that version rejects some requests that older code sends. Request code written years ago can therefore fail once the SDK beneath it moves to a new major version.

Upgrading was still the right step, because the latest release of each SDK is the one to use on this platform, whose clients are in beta. The remaining work is to migrate the rejected requests to API version `2026-10-21`.